An identity engineer at an asset manager works with Microsoft Graph every day. Her manager asks whether settings for Claude in Office can be written for individual employees, and she wants to know if the admin tooling has a way to do that through Graph.

It does. The claude-for-msft-365-install plugin, which Anthropic publishes in its anthropics/financial-services repository for configuring the Claude Office add-in to call an organization's own cloud, includes this command:

```
/claude-for-msft-365-install:update-user-attrs
```

It writes per-user config for the add-in via Microsoft Graph extension attributes. She runs it inside the session once the plugin is installed. It is distinct from `/claude-for-msft-365-install:bootstrap`, which builds a hosted endpoint for per-user MCP servers, skills and dynamic config.